**Decision guide: where should a Sign in with Claude flow finish?**

These questions apply when a desktop, CLI, or mobile app is waiting for the outcome of Sign in with Claude (beta).

**Can the back end take the callback while the app polls for the result?** No. The `state` value ties a callback to a request, but a match says nothing about who approved it. An attacker could begin a sign-in, send the link to a victim, and be logged in as the victim after approval. The sign-in has to finish on the device where it began.

**Can the callback reach that device at all?** If it can't, as with a chatbot, don't start sign-ins there. Letting someone paste the callback URL or its code into the app is never an allowed substitute. Also avoid starting from a page that recognizes a chatbot's or app's user through something forwardable, like a token in the page URL or a code issued by the chatbot or app.

**Which redirect URI fits?**

| App | Redirect URI |
|---|---|
| Desktop or CLI | Can be a local redirect URI |
| CLI over SSH | Local URI, with the user forwarding its port |
| Mobile | Can be its own HTTPS URI that opens the app |

Should the mobile URI open in a browser, the server behind it discards the code and redirects to an error page.

**Where do the remaining steps run?** These are the code exchange, ID token validation, and account creation or linking. A public client, which has no client assertion, performs them in the app. A confidential client passes the code, code verifier, `nonce`, and redirect URI to its back end, which performs them and returns the session in the response body instead of a cookie.